The owner of a small trading business has been paid from a wallet whose address looks nothing like the ones he usually sees. He fears that an automated export will drop whatever it cannot classify.

The `tres-export-3rd-party-contacts` skill in the TRES Finance plugin for Claude Code does not skip such an address. It infers each address's network from its format: `cosmos1` at the start means Cosmos, `osmo1` means Osmosis and `bnb1` means BNB Beacon Chain, among other rules. When an address matches no known pattern, the skill sets its Network to "Unknown" and keeps it, because it is still a valid counterparty.

The owner will find the address in the exported XLSX workbook, marked "Unknown" in the Network column of the "Address details" tab, and can name it on the "Contacts" tab.